When a tester whom you believe you added still sees that the app is in testing, compare the address you entered with the one on their Claude account. Capital letters won't be the cause, since case is ignored. Any other difference will be, including a tag such as `+test`, which makes `name+test@example.com` distinct from `name@example.com`. That's the exact-match rule of the **Test users** list for Sign in with Claude (beta) OAuth apps in the Claude Console.